**Remote Control and CLI computer use by plan**

Remote Control and computer use in the CLI are two Claude Code features that share the same availability across Claude subscription plans. Both are available on Pro, Max, and Ultra. On Team and Enterprise, both are Owner-enabled, so access depends on an Owner enabling them. This applies to sessions signed in with a claude.ai account. Some plan features are turned off in Enterprise organizations that have the HIPAA configuration applied.